**Review notes: a refactoring pull request and its Claude Approvals check**

These notes come from a review in a GitHub repository that uses Claude Approvals, a check reporting who still has to approve a pull request.

**Author:** I opened the refactor and there's no **Claude Approvals** check.

**Reviewer:** It's still a draft, and a draft gets no check. Mark it ready for review.

**Author:** Done. Now Claude has commented that Approvals "did not run on this change".

**Reviewer:** Do what the comment says. One cause of that message is a pull request that moves a file into or out of the paths covered by the policy's rules, and yours moves a file out of them. Make the move in two pull requests: one adds the file under its new name, and the other removes the old one.

**Author:** I also have a pull request against our release branch, and it has no check either.

**Reviewer:** That's expected. Our policy is in observe mode, and in that mode a pull request aimed at a branch other than the default branch gets no check unless it changes a policy or classifier file. With an enforced policy, the check could also be missing when none of the changed files falls under a rule.

**Author:** My policy edit shows the title **This change breaks a policy file**.

**Reviewer:** Then the fault is in that pull request's own copy. Read the messages under **Policy files in this change** in the check's summary, and correct the file in the same pull request. If a summary ever names our organization's policy file, that file is fixed in the config repository.